When a task involves filling in a web form, clicking through a site, or reading its pages, Claude has two ways to get there. If the user wants the work done in their own Chrome browser, the route is Claude in Chrome. The alternative is the browser built into Claude Desktop, which Claude can reach only as long as Claude Desktop stays open. Access to local files and computer use (controlling apps by clicking and typing) also depends on the desktop app being open.